**Q: Our plugin hooks never got in anyone's way on Macs. I assume a Claude Desktop update can't change that, so we can push it to everyone at once?**

That assumption didn't hold for Claude Desktop v7.37095.0 (2026-11-24). The release changed how plugin hooks run on macOS in Cowork and Chat, and also in the Code tab of third-party deployments. As a result, some hooks could block actions that they hadn't blocked before.

The release notes advised a staged rollout: test your plugins' hooks on one Mac running v7.37095.0 before other computers update. A trial on a single machine shows whether a hook that used to let an action through now stops it, while the rest of your Macs stay on the earlier version.